A teaching assistant has to compare about ten attempts at one proof and needs them in a uniform shape, with unfinished work marked as unfinished. In the math-olympiad skill, from Anthropic's anthropics/claude-plugins-official repository, each solver agent returns only its final state, not its intermediate rounds, in this format:

```
**Verdict**: complete solution | partial result | no progress
**Rounds**: [how many verify→correct cycles]
**Method**: [key idea, one paragraph]
**Detailed Solution**: [full step-by-step, every step justified]
**Answer**: [if applicable]
**Self-verification notes**: [what you caught and fixed; remaining concerns]
```

The solver prompt also sets the standard for honesty: "A correct answer from flawed reasoning is a failure. If incomplete, say so honestly. Never hide gaps." The Verdict field lets a solver report a partial result or no progress, and the Self-verification notes field is where it lists what it caught and fixed and any remaining concerns.